**"Review the auth module for security issues" as an HTTP request**

That instruction reaches an agent in Claude Managed Agents (beta) through one POST, provided a session exists and its ID is in `$SESSION_ID`. The words sit in a text block, the block sits in `content`, and the whole event sits in the `events` array. The request needs the version and beta headers written out below, and the event's `type` is `user.message`.

```bash
curl -X POST https://api.anthropic.com/v1/sessions/$SESSION_ID/events \
  -H "Content-Type: application/json" \
  -H "x-api-key: $ANTHROPIC_API_KEY" \
  -H "anthropic-version: 2026-10-21" \
  -H "anthropic-beta: managed-agents-2026-04-01" \
  -d '{
    "events": [
      {
        "type": "user.message",
        "content": [{ "type": "text", "text": "Review the auth module for security issues" }]
      }
    ]
  }'
```